The scope of a smart report in Claude Enterprise defines what Claude analyzes, and it has five parts. These are a team, a time range of up to the last 28 days, one or more products, the focus areas for the analysis, and any custom questions for Claude to answer while it analyzes the transcripts. The product choices are chat, Claude Code, Claude Cowork, and the unified chat and Cowork experience. An organization with zero data retention for Claude Code gets reports that leave Claude Code out.